**Q: As I understand it, the testdino-runs skill in the TestDino plugin covers five tools, and `health` isn't among them even though the workflow calls it. Correct?**

Yes, that's correct. The description of testdino-runs, a skill for inspecting automated test results in the TestDino plugin (GitHub repository anthropics/claude-plugins-community), names five TestDino tools:

- `list_testruns`
- `get_run_details`
- `list_testcase`
- `get_testcase_details`
- `debug_testcase`

The `health` tool is missing from that list, yet it appears as the first step of the skill's preferred flow, to be called when the `projectId` is not known. So six tools come up in total: the five for runs and testcases, plus `health`, which according to the TestDino README returns your identity, connector scope and the `projectId` values you can use.